Once a harness no longer injects a per-turn reminder and strips it later, its eval needs another run. On Claude API models with preserved thinking, such as Claude Fable 5.1, that kind of edit had invalidated the `thinking` blocks after it. The rerun uses the fixed code but does not remove `drop_block`: the setting that drops invalidated reasoning remains in place, matching the earlier run on the unfixed code (Arm 2). This post-fix run under `drop_block` is what the three-arm protocol labels Arm 3.